**Where in the values file do I tell the server about my bucket?**

*Kubernetes, self-hosted Claude Managed Agents. Bucket and permissions are done. What's the YAML, and does anything else change?*

Name the store under `server.config.files.store` in your server values file to turn on the Files API (in preview), and add 1 GiB of memory in `server.resources`. This example uses Azure Blob Storage, and its memory figures start from the chart's default:

```yaml
server:
  resources:
    requests: {memory: 2560Mi}
    limits: {memory: 7Gi}
  config:
    files:
      store:
        backend: azure
        azure: {account: acmecmafiles, container: files}
```

Substitute your own Azure account and container. For a different cloud, swap the value of `store`:

* **Amazon S3:** `{backend: s3, s3: {bucket: <bucket>, region: <region>}}`
* **Google Cloud Storage:** `{backend: gcs, gcs: {bucket: <bucket>}}`

Then apply the change.